**Why even a thank-you gets deliberated**

Logs from a veterinary clinic's scheduling assistant show something the developer didn't expect: the model reasons before nearly all its replies, even brief confirmations of an appointment. The assistant runs on Claude Fable 5.2 (`claude-fable-5-2`) through the Claude API, with adaptive thinking and effort set to `high`.

This is how that model behaves. Adaptive thinking lets Claude determine per request whether to think, and effort sets how many tokens Claude spends on the whole response, including how often and how deeply it thinks. At `high` effort and higher, Claude Fable 5.2 thinks before almost every reply.

The developer should plan for thinking on most turns at those levels, and for its cost, since the full thinking is billed whatever the `display` value. Effort is the setting that bears on frequency. The code must still handle an occasional reply without thinking.